Fixing an underscore in a Claude Enterprise MCP tunnel route takes three actions in order. First, rename the route with hyphens, for instance from `billing_api` to `billing-api`, because a wildcard certificate doesn't cover an underscore. Second, apply the change to the install. Third, add the connector again. The last action is needed because the new name produces a new connector URL. Research preview tunnels follow this sequence only on release 3.0.0 or later.